**`invalid_request_error` in Message Batch results**

`invalid_request_error` is an error type that can appear on an `errored` result from the Claude Message Batches API. It means the request body has to be fixed before the request is sent again. Other errors, such as server errors, allow a direct retry. In the Python SDK the type is found at `result.result.error.error.type`:

```python
import anthropic

client = anthropic.Anthropic()

for result in client.messages.batches.results("msgbatch_01HkcTjaV5uDC8jWR4ZsDV8d"):
    outcome = result.result
    if outcome.type == "errored":
        if outcome.error.error.type == "invalid_request_error":
            print(f"Validation error {result.custom_id}")
        else:
            print(f"Server error {result.custom_id}")
```